**Putting a repository in the Linear agent's container**

For the agent behind the Linear × Claude Managed Agents bridge to have a GitHub repository in its session container, the repository is mounted at the moment the session is created. That makes it a change to the `sessions.create` call, and session-side code in this quickstart lives in `src/agent.ts`. The call receives a `resources` list, shown here with the remaining fields left as `...`, whose entry has the type `github_repository`:

```
resources: [{type: "github_repository", ...}]
```